# Troubleshooting: External Storage setup requests keep returning errors

**Applies to:** the Admin API requests that set up External Storage, the customer-owned bucket used with Enterprise Frontier Safeguards (EFS). EFS is in beta.

## Symptom: every setup request fails

Three prerequisites can cause this:

1. **Access.** The requests return an error until your organization has access to Enterprise Frontier Safeguards.
2. **Beta header.** A request that omits the beta header returns an error.
3. **Token scope.** If you authenticate with an access token, it needs the `org:admin` scope.

## Symptom: `inference_data_privacy` isn't a valid field

This different error comes from the attach and detach requests when the beta header is missing. Add the header and resend. Should the message still appear when your organization has EFS access and the header is present, contact your Anthropic account team.

## Symptom: a 400 with `grant_required`

Here `error.details.error_code` reports a gap in Anthropic's approval. Anthropic can approve customer-owned storage either for an entire organization or for selected workspaces. On an attach request, `grant_required` means the approval doesn't extend to that workspace, and nothing has changed. The register and activate requests can return the same code, but no workspace is involved at those steps, so the message concerns the organization's approval.

Resolve it in this order:

1. Confirm that an Organization Admin has accepted the EFS and Enterprise Data Controls terms. Do this before contacting Anthropic.
2. Ask your Anthropic account team for the approval, then resend the request.
3. If approval has just been granted and `grant_required` still comes back, send the request again, because a fresh approval can take a short while to reach the API. Go back to your account team if the error persists.